`user.interrupt` sent to a Claude Managed Agents session that is already `idle` is normally a no-op. One exception applies to self-hosted environments. If the worker failed the work item it had claimed, for instance through a memory-store mount error, the session sits `idle` with `stop_reason: requires_action` and no error event. An interrupt then re-queues the work for the next worker claim.